When many Claude API requests together make up one job that has a finish time, the useful question is how long the job takes from start to end with as many requests in flight as production uses. A single request's duration doesn't answer it. The `/claude-api latency-optimize` workflow describes the default measure for this case as the whole job's wall-clock time at production's concurrency.